**Managed Agents coverage inside Claude Code**

Managed Agents joined the Claude API as a subject handled by one of Claude Code's skills. Entries for both 2.1.97 and 2.1.98 in the anthropics/claude-code changelog note the change, describing Managed Agents as covered alongside the Claude API. The skill that received this update is invoked as `/claude-api`.